**Worked Example: Trying the Prior Auth Review Sample Skill in Claude Code**

Dana is a clinical reviewer at a payer and wants to try the Prior Auth Review sample skill in Claude Code. She begins with a command that adds the `anthropics/healthcare` plugin marketplace:

```
/plugin marketplace add anthropics/healthcare
```

Her second command installs the skill from that marketplace:

```
/plugin install prior-auth-review@healthcare
```

Before putting the skill to use, Dana reviews its README.md file. She also notes where her team's process may call for changes, because the skill is a sample that serves as a starting point to customize for one's own use cases.

She then gives Claude a prior authorization request packet, the set of documents submitted with a request. The skill digests the documentation and performs its initial checks, which include CPT Codes, the CMS Coverage Database, ICD-10 Lookup and the NPI Physician Registry. Once those checks are done, it pulls clinical data out of the packet, summarizes the argument for medical necessity from that data, and confirms whether every required document is present.

Dana now has check results, a medical necessity summary and a confirmation about the packet's completeness. The initial checks are meant to be verified by a human reviewer, and here Dana is that reviewer. She goes through the NPI Physician Registry result, the ICD-10 Lookup, the CMS Coverage Database result and the CPT Codes one at a time, verifying each before she relies on it.